A DevOps engineer builds a Linux container for unattended Claude Code jobs. She passes `--dangerously-skip-permissions`, the flag that lets Claude act without asking first, and Claude Code will not start. The container is running as root.

Root is the cause. On Linux and macOS, Claude Code refuses to start with `--dangerously-skip-permissions` when it runs as the root user. The fix is to run the container as a non-root user and launch Claude Code from there. The same rule holds for the other recommended environments: a virtual machine or the sandbox runtime (a beta research preview) must also be run as non-root.

She should keep the container rather than move the job to the host. Without prompts, the isolation boundary is what protects the system, and this flag should always be used inside a container, a VM, or the sandbox runtime.